**Our nightly job uses `claude -p`, and `~/.claude.json` got damaged on the build machine. Can Claude Code recover by itself next time?**

It can, starting with Claude Code v2.1.348. Set `CLAUDE_CODE_RESTORE_CONFIG_FROM_BACKUP` to `1`, and `claude -p` (non-interactive mode) replaces a damaged `~/.claude.json` with a backup and carries on running.

```bash
export CLAUDE_CODE_RESTORE_CONFIG_FROM_BACKUP=1
claude -p "Summarize yesterday's commits"
```

There is a cost: anything that changed in that file after the backup was taken is lost. Placement also matters. Claude Code disregards this variable when it appears in the `env` block of a settings file, so export it in the shell or job environment that launches `claude`.